A structural biologist has just joined a discovery group and wants to run her first binder design session. Before she books GPU time, she wants to know whether her account is actually cleared to do the work.

The Binder Gauntlet guide, which covers the `binder-gauntlet` skill in Anthropic's `anthropics/life-sciences` repository for designing and checking de novo miniprotein binders, lists four access prerequisites. Her organisation must be approved under the program. She must belong to the group that holds the grant. The program's model must appear in the model selector on her surface. Her declared use case must cover this work.

In Claude Code she first confirms the organisation, then selects the program's model, replacing `<id>` with its identifier:

```
/status
/model <id>
```